**Q: Which Anthropic tools should I hand to a coding agent that fixes bugs in my repo and checks its own work?**

Use the text editor tool together with the bash tool. The text editor reads and modifies files, while bash runs tests and build commands. Between them they cover the canonical software-development loop: inspect the code, make an edit, run the tests, and repeat. In a Claude API request, the `tools` array for this coding agent pattern looks like this:

```json
{
  "tools": [
    { "type": "text_editor_20250728", "name": "str_replace_based_edit_tool" },
    { "type": "bash_20250124", "name": "bash" }
  ]
}
```

Note the editor's name: type `text_editor_20250728` goes with `str_replace_based_edit_tool`. Both tools are client-executed, meaning that your application carries out the file operations and commands.